**Letting people browse before they sign in**

An online store's MCP server can let a customer search products through Claude with no sign-in, then require sign-in when the customer asks about their orders, much as websites allow browsing but ask for a login to show an account. This is worth its extra code only when some users may not yet have an account, and it's possible only with OAuth sign-in. The Claude app labels the setting **Sign in when needed**, and the setup is called lazy authentication.